Hunting for a special agent token rate has stalled the budget for a used-car pricing assistant, which reuses a long valuation guide and looks up listings online. It runs on Claude Managed Agents.

No such rate exists. Every token a session consumes is billed at the model's ordinary price, for example $2 / MTok input and $10 / MTok output on Claude Sonnet 5.6, where MTok is one million tokens. Prompt caching, which reduces the cost of repeated context such as the guide, uses identical multipliers inside sessions. Cache read prices differ by model: $0.10 / MTok on Claude Sonnet 5.6, but $0.50 / MTok on Claude Opus 5.

Web searches triggered in a session cost the standard $10 USD per 1,000 searches, so 300 listing lookups add $3 USD. Session runtime is billed in addition.